**Get Work Item (Claude API, beta)**

Get Work Item is a beta Claude API endpoint that retrieves detailed information about one specific work item, a unit of work in a self-hosted environment. It is called with the GET method, and both of its path parameters are strings: `environment_id` names the environment and `work_id` names the item.

```
GET /v1/environments/{environment_id}/work/{work_id}
```